The output template of `/comp-analysis`, a skill in Anthropic's HR plugin, has three parts. Market Benchmarks is a percentile table followed by a sources line. Band Analysis appears only if data is provided and uses these columns:

```markdown
| Employee | Current Base | Band Min | Band Mid | Band Max | Position |
|---|---|---|---|---|---|
| [Name] | $[X] | $[X] | $[X] | $[X] | [Below/At/Above] |
```

Recommendations covers specific compensation recommendations, equity considerations and retention risks if applicable.